Three appends make up each tool-using round of a Claude Fable 5.1 agent loop in Python. First comes the model's reply, unmodified and with its thinking blocks: `messages.append({"role": "assistant", "content": response.content})`. If `response.stop_reason != "tool_use"`, the loop breaks there. Otherwise the second append is `{"role": "user", "content": tool_results}`, containing tool results and nothing more. The third is `{"role": "system", "content": BATCH_NUDGE, "clear_at": "next_user_message"}`, where `BATCH_NUDGE` asks the model to request independent calls together. This is the batching loop pattern, and its turn-scoped system message requires the Claude API beta header `mid-conversation-system-clear-at-2026-08-21`.